"Summarization with Claude" is a guide kept in the `capabilities/summarization` directory of the GitHub repository anthropics/claude-cookbooks. Its subject is Claude's ability to summarize and synthesize information from multiple sources, which it explores using various techniques. The guide sits under the Capabilities part of the Claude Cookbooks, a collection of guides that showcase specific capabilities where Claude excels.